Helen manages software for a construction firm on a Team plan. She is content that Claude can read email but not act on it, and since those actions have been off from the start, her plan is to touch nothing.

Leaving things alone won't keep them off. Organizations that used Claude's Microsoft 365 connector before write tools or the Teams write tools launched have some write tools blocked by default. On or after December 9, 2026, in Team and Enterprise organizations that added the connector before November 9, 2026, tools still blocked by default and unchanged will be turned on and set to Needs approval. To keep a tool off, Helen sets it to Blocked under "Microsoft 365" in Organization settings > Connectors. If the whole connector is set to Blocked, its tools stay blocked. Organizations that have enabled HIPAA aren't part of this change.